Mei, a freelance consultant, has just received a new Linux laptop with little on it besides Node. A client expects infrastructure work this week, and she wonders how much she must install before she can manage Terraform-compatible configurations from Claude Code.

With the Turf plugin the list is short. According to its Claude marketplace listing, Turf needs Node 18+ on macOS or Linux, and nothing else. Two details explain why: the first start downloads Turf, and the engine starts on demand, so Mei does neither step by hand. The Turf component included with the plugin runs on her own computer.

What she has to check is that her Node version is 18 or later. Her laptop already meets the operating system requirement, as a Mac would.